Voice recording sharing is an optional setting in Claude for iOS and Android. It lets a person give Anthropic the audio of their voice mode conversations and dictated prompts so that Anthropic can improve those two features. The setting is off unless the person turns it on. It is offered on Free, Pro, Max, and Ultra plans, and it isn't available on Team or Enterprise plans or to organizations with zero data retention (ZDR).